**I work at a large company and I'm skeptical. Doesn't an AI-native development process push people out of the decisions and ignore how big organizations are governed?**

That isn't the approach that Claude Academy's AI-native SDLC playbook describes. In that playbook, the transformed software development lifecycle keeps human judgment at the center of the process. It also takes account of the governance and regulation requirements that large enterprise organizations work under. So the playbook pairs two ideas: more advanced models and harnesses can change the entire lifecycle, and that change happens with people's judgment still central and with enterprise governance and regulation considered.